Reviewing a stack of student work, a supervising attorney wants to know at a glance whether a given client letter was mostly the student's drafting or mostly Claude's. The `client-letter` skill in the legal-clinic plugin of Anthropic's anthropics/claude-for-legal repository addresses this with a required line. The skill works in one of three pedagogy postures, `assist`, `guide` or `teach`, which set how much Claude writes. Whatever the posture, the skill tells Claude that the output always includes:

```
**Pedagogy mode: [assist/guide/teach]** — set by your supervisor's guide. This means I [description of what the student did vs what the skill did].
```

The line names the mode, states that it came from the supervisor's guide, and describes the division of work between the student and the skill.